**Is `CLIENT_ASSERTION_FILE` supposed to contain the token itself?**

*I exported the JWT string into that variable for my Python Sign in with Claude (beta) service.*

Set the variable to a path instead: the location of the file that holds the client assertion, which is the short-lived JWT from your identity provider. The helper opens that file and trims surrounding whitespace:

```python
import os
from pathlib import Path


def client_assertion() -> str:
    return Path(os.environ["CLIENT_ASSERTION_FILE"]).read_text().strip()
```

Notice that the read happens inside the function, with no caching. The file rotates, so each call picks up the JWT that's there at that moment. Call `client_assertion()` whenever you need the value. A public client has no assertion and leaves this function out.